An engineer sees a declined Claude API request while committed tokens per minute remain unused. The regular rate limits can explain it: any request whose servicing would exceed them is declined. Prioritized requests consume the rate limits as well as the committed capacity, so this rule covers Priority Tier too, the legacy service tier available only under an existing capacity commitment.